**Code review: a pull request that moves a service to version 2 of the Anthropic Ruby SDK**

*Pull request description, as submitted:* "Upgrades our service to version 2 of the Anthropic Ruby SDK. I checked the migration note in `anthropics/anthropic-sdk-ruby` and it lists no steps, so I only changed the version number."

*Reviewer:* The conclusion doesn't follow from what you read. A migration guide is the set of instructions for moving an application from an earlier release of a library to a newer one, and for version 2 of the Ruby SDK that guide is part of the Claude API docs. The note in the repository lists nothing because its only job is to direct you to that guide.

*Author:* So an empty-looking note says nothing about how much work the upgrade needs?

*Reviewer:* Correct. It tells you where the instructions are and leaves their content to the guide. Anthropic's direction for anyone upgrading the Ruby SDK to version 2 is to follow the migration guide in the Claude API docs, and this change hasn't done that yet.

*Requested changes:*

- Read the Ruby SDK's version 2 migration guide in the Claude API docs.
- Apply whatever it prescribes to this service.
- Update the description to cite that guide as the basis for the upgrade, in place of the repository note.